How much Claude spends in tokens on an answer can be chosen request by request. With the Anthropic Python SDK, the choice travels as a small dictionary passed to `client.messages.create`, next to the model, the token limit and the messages:

```python
client = anthropic.Anthropic()

response = client.messages.create(
    model="claude-opus-5-6",
    max_tokens=16000,
    output_config={"effort": "low"},
    messages=[{"role": "user", "content": "Name three risks of weekly deploys."}],
)
```

That dictionary is the `output_config` parameter, and its key names the Claude API setting involved: `effort`.